Denial and an `is_error` result are the two means of cancelling a waiting tool call in Claude Managed Agents (beta). They apply when a thread of a dynamic workflow run still has a call waiting on the client after a `user.interrupt`. A call that asks for confirmation is cancelled by denying it. An allowed custom tool call is cancelled by sending its result with `is_error` set to `true` and a text in `content` that says why, for example "Cancelled because the user interrupted the session."